Three small money chores are waiting for Tomasz, a night-shift nurse. He owes a colleague for his share of Friday's dinner, his brother still has to pay him back for concert tickets, and he gives his flatmate the same amount each month for their shared bills.

All three fit the purpose of the Versine plugin for Claude, which is everyday money between a user and the people that user knows. Versine's listing on the Claude marketplace gives three examples: settling up after dinner, asking a friend for repayment, and arranging a payment that repeats every month. Tomasz can ask Claude to draft the dinner payment and the request to his brother, and to set up the monthly payment. According to the listing, he approves every payment in the Versine app.